**We gave our Compose project its own name long ago and later added an egress file. What do I export before upgrading self-hosted Claude Managed Agents?**

Two variables, both in the terminal where you run Compose commands. Export your custom project name as `COMPOSE_PROJECT_NAME`. Because the stack uses an extra Compose file, also list every file in `COMPOSE_FILE`:

```bash
export COMPOSE_PROJECT_NAME=<your-project-name>
export COMPOSE_FILE=docker-compose.yml:docker-compose.egress.yml
```

"Every file" includes `docker-compose.yml` itself, plus `docker-compose.override.yml` if you have one, so add the override file to the list in that case. In the same terminal, run `unset ANTHROPIC_BASE_URL ANTHROPIC_API_KEY ANTHROPIC_AUTH_TOKEN`, or Compose passes those values to your server.